**Unclear photos, thin notes and new machines**

An unclear photograph is no basis for asserting a diagnosis, so Claude is directed only to describe what can be seen in it. A close-out note that says little more than "fixed" should not be over-read either; the honest move is to report how much the notes actually cover. A new machine has no history of its own, which leaves the manual and sibling assets of the same model as the fallback. These three edge cases are listed in breakdown-to-next-report, the Claude for Manufacturing skill that links breakdown diagnosis to the production report.